**Extra work for Python, TypeScript, and PHP preview clients**

Three SDK languages leave one task to the developer when rendering Claude Managed Agents (beta) responses live: remembering which partial text belongs to which event. With Python, TypeScript, or PHP, application code stores previews by event `id`, looks up the matching entry whenever an `event_delta` fragment arrives, and folds the fragment into it. A Python client can declare that store as follows:

```python
previews: dict[str, BetaManagedAgentsAgentMessageEvent] = {}
```